Due diligence, contract analysis, and litigation discovery are tasks where efficiency is crucial, and manual review of many documents can consume a great deal of time and money. Claude cuts that burden by processing and summarizing legal documents quickly and in bulk. For a developer deciding whether to use Claude for legal summarization, this situation matches one of the key indicators: wanting efficient, affordable review of a high volume of documents.